**Can I advertise that my platform "has" Cyber Verification Program approval now that a client got in?**

I assumed the approval attaches to us, since the client reaches Claude through our organization.

**Answer:** It doesn't attach to you. When an end customer is approved for an Anthropic program such as the Cyber Verification Program, that approval belongs to the customer and not to your platform, even though their requests arrive under your organization. What falls to you is the user profile. On Claude Platform, a profile is required for any end customer who uses an Anthropic program through your platform, and it lets Anthropic tell that customer's requests apart from everyone else's.